A controller at a mid-sized company keeps the books in one system and does much of her daily thinking in Claude. Each time she needs a figure, she switches windows, finds the record, and copies it over. She wants to reach that data from inside the conversation.

If her company's books are in Campfire, an ERP (enterprise resource planning system), the Claude marketplace has a listing for it at claude.com/marketplace/plugins/campfire. Its tagline is "Search, analyze, and export Campfire data". The listing says the integration lets users search, analyze, and retrieve data from their Campfire ERP directly in Claude, which is the step she has been doing by hand.

To get it, she goes to the Campfire page in the marketplace and selects "Add to Claude", which opens in a new tab.